**If I ask Claude in Slack to open a thread for each item on my list, doesn't it just work through them one by one? I assumed it was all one queue.**

The threads aren't one queue. When Claude Tag fans a list of independent tasks out across Slack threads, every new thread gets its own session, and each session runs in its own sandbox. The tasks therefore run at the same time.

That separation also affects how you check the results: each task can be reviewed on its own. If you fan out four bug fixes, you can open the thread for one of them and look over that fix separately from the other three.